Three days, seven days, and fourteen days are the cleanup intervals in an Amazon S3 bucket holding Claude's Sealed Safety Data. The shortest applies to old versions under `slab/` and `media/`, which get deleted. The middle one stops multipart uploads left incomplete, and the longest expires inventory reports. A further rule clears leftover delete markers. These belong to the lifecycle rules of customer-owned storage, a beta feature of Enterprise Frontier Safeguards (EFS).